The Claude commerce agent repository, Anthropic's forkable blueprint for consumer and merchant agents, ships with four reference implementations: retail, travel, telecom, and entertainment. Anthropic describes the four as starting points. The agent pattern they demonstrate isn't limited to any of those industries, according to Anthropic's Claude for commerce page.